**Side effects of resending a recorded conversation**

A team tests preserved thinking on Claude Opus 5.5 (whether thinking blocks still match earlier history) by resending recorded Claude API requests. Their agent has a custom order-lookup tool and web search. The order lookup stays idle during the replay, as the recording contains its earlier results. Each resent Messages request costs money, though, and the search can execute afresh on the API side should the model call it. That exposure applies to the server-side tools in a request: web search, code execution and MCP connectors.